Analytics cookies on Anthropic's websites enhance the performance of Anthropic's Services, although the Services can be delivered without them. Typical uses are analyzing website traffic, analyzing website performance, and understanding how a person interacts with the website or the Services. A person can control how and when their personal data is shared or used, for example by enabling global privacy controls in the browser.